**Accepting an artifact invitation sent to another email address**

Your Claude account doesn't have to match the address that received an artifact invitation (email invitations are in beta). Open Claude's email, which names the inviter's address and your access level, follow "View invitation," and sign in with your existing account in a web browser. With a different address, the button to click is "Accept with this account"; otherwise it's "Accept and open." Seeing "This invitation isn't available" means you should sign in using the address the email went to.